Several credentials can exist on one machine, yet an Anthropic client built without any in code uses just one for the Claude API. In the Python SDK v2 and the TypeScript SDK v1, the active profile on disk is the final fallback. The workload identity federation variables beat it, a profile named by `ANTHROPIC_PROFILE` beats those, `ANTHROPIC_AUTH_TOKEN` ranks higher still, and `ANTHROPIC_API_KEY` comes first. Having the key and the token variables set together produces a single logged warning, and the key is what gets sent.